**Q: Checking an assumption before I add the Pigment connector to Claude: it only looks up numbers, and it uses my normal Pigment access. Correct?**

Half of that is right. On access, the Claude marketplace listing for the Pigment connector says, "All requests respect your existing permissions and access controls," so your current Pigment permissions apply to the requests made through Claude. On scope, the listing describes more than lookups. It names four things that you can do with data from your Pigment workspace: query metrics, surface insights, generate forecasts and create reports. Querying metrics is only the first of those four.